**We have three environments in self-hosted Claude Managed Agents on Kubernetes. What's the "dispatcher", and do I stop it once or three times for an upgrade?**

The dispatcher is the component that manages sandboxes, and you stop it once per environment, so three times. After sessions have finished, and while the servers are still running, run these commands for each environment. Change only the namespace after `-n`:

```bash
kubectl -n cma scale deployment cma-dispatcher --replicas=0
kubectl -n cma wait --for=delete pod -l anthropic.com/role=dispatcher \
  --field-selector=status.phase=Running --timeout=2m
kubectl -n cma delete pod -l anthropic.com/role=sandbox
```

The first command scales the dispatcher to zero, the second waits up to 2 minutes for its running pods to be deleted, and the third ends the sandbox pods. Stop the servers after all three environments are done.